**Server names in `/mcp__servername__promptname`**

The `/mcp__servername__promptname` form runs an MCP server's prompt as a command in Claude Code, and it has a rule for the server name. ASCII letters, digits, underscores, and hyphens are typed as they are. Any other character in the server name must be replaced with `_`. A server named `my.server` with a prompt named `list_prs` is therefore typed as:

```text
/mcp__my_server__list_prs
```